"Authorizing for" is the browser line that names the organization during sign-in to the Claude for Microsoft 365 add-in. If it names another organization, or "Signed in as" appears in its place, the browser is signed in to another Claude organization or a personal account. The member selects "Switch organization", picks the correct one, and only then selects "Authorize". A member who already authorized starts over by logging out of the add-in, which permanently deletes their saved Outlook conversations and writing style. If switching isn't possible, the admin invites or provisions the member's work account.